**One server name that blocks all personal tool registrations**

All tool registrations from personally installed plugins in Claude Code are refused while the organization's policy names an MCP server whose name contains neither a letter nor a digit. The check on `user`-tier registrations compares folded names, and a name of that kind folds to nothing, which leaves no way to distinguish it from any other name. The blanket refusal happens at the `tool.register` event and is made by the sec-default mod, the security default for organizations.